Catching obvious anatomy errors in an AI-edited image takes roughly 5 seconds with six checks. Claude looks at hands (five fingers apiece, attached wrists, natural curl, none doubled or floating), eyes (matched, pupils intact, brows symmetric), ears (only two, symmetric, jewelry matching), the mouth (lips undistorted, teeth not broken) and held objects (logical contact, no phasing through). A general check then rejects extra arms, doubled features, floating limbs or surreal artifacts, except where the user explicitly asked for them. These make up the quick checklist in the QuickDesign skill from anthropics/claude-plugins-community.